An IT manager at an engineering company on Claude's Enterprise plan has two goals. She wants employees to email her service desk about seats, and she wants two of her administrators to be able to reach a person at Anthropic. She assumes one setting covers both.

Claude handles these separately. The internal help contact, available on Team and Enterprise plans, is someone inside the organization whom members contact about access, seats, and features the organization manages; members see it in Settings > Account. Support contacts are a different setting, which controls who can reach Anthropic's human support team on Enterprise plans. For her first goal, a Primary Owner or Owner enters the service desk's address in the Internal help contact section and clicks "Save changes." For the second, the administrators need to be designated as support contacts, because the help contact is separate from that list.